**Q: I'm new to this. My little Claude Agent SDK agent only lists files in a folder or runs one grep. Should I turn reasoning up as far as it goes so it gets things right?**

Go the other way. Agents that do simple, well-scoped tasks, and listing files or running a single grep are exactly that, should use a lower `effort` level to reduce cost and latency. The `effort` option sets how much reasoning Claude applies, and lower levels use fewer tokens per turn.

The `"low"` level means minimal reasoning and fast responses and is intended for file lookups and listing directories. The top level, `"max"`, is intended for multi-step problems requiring deep analysis. Set `effort` in the top-level `query()` options, provided your model supports the parameter, since not all models do.